**Audit worksheet: cataloguing every `budget_tokens` call in a codebase**

Search the repository for `"type": "enabled"` and `budget_tokens`. Each match is a Messages API request using extended thinking, Claude's deprecated fixed-budget thinking mode. Record four things per call.

**1. Model and platform.** Support depends on the pair.

| Platform | Available | Deprecated |
| --- | --- | --- |
| Claude API | Claude Mythos Preview, Claude Opus 4.5, Claude Haiku 4.5 | Claude Opus 4.6, Claude Sonnet 4.6 |
| Amazon Bedrock; Microsoft Foundry (hosted on Azure) | Claude Haiku 4.5 | none listed |
| Amazon Bedrock (bedrock-runtime); Claude Platform on AWS; Claude Models on Google Cloud (Anthropic managed or Google managed); Microsoft Foundry (hosted on Anthropic) | Claude Opus 4.5, Claude Haiku 4.5 | Claude Opus 4.6, Claude Sonnet 4.6 |

Flag any call planned for a Claude 4.7 or later model, since those return a 400 error for this setting.

**2. Budget size.** Mark values above 32,000. Those requests belong in batch processing, which avoids timeouts. Question other large values too, because extra budget buys more reasoning at diminishing returns and with longer latency.

**3. Tools.** Note whether the call forces a tool, which produces an error under extended thinking. Note also whether the design expects Claude to reason between tool calls, which extended thinking provides only with a beta.

**4. Migration status.** For a call whose model accepts adaptive thinking, write down the three edits: remove the budget, set the `thinking` type to `"adaptive"`, and pick an effort level. Schedule a comparison of outputs as well, because some behavior changes after the move.